A payroll operations lead asks what guarantees that the rewritten system will still calculate pay the old way. In the code-modernization plugin, the answer is the Behavior Contract in the Modernization Brief that modernize-brief writes.

The contract lists the P0 rules from `BUSINESS_RULES.md`. These are the rules the system's core purpose depends on, or that are costly if wrong. They must be proven equivalent before any phase ships, and they become the regression suite. Any P0 rule below High confidence is flagged as a blocker that needs confirmation from a subject-matter expert (SME) before its phase starts.

An uplift, a version bump on the same stack, may have no rules file. In that case the contract is the baseline: `analysis/$system/BASELINE.md` and the result files it points to, which the new version must reproduce.